**Q: Our company uses Anthropic's products. When Anthropic runs its Clio usage research, could it be studying what our company in particular does?**

No. When Clio, Anthropic's privacy-preserving analysis system, is used for research or for aggregate analysis of product usage, it never analyzes the behavior of any specific individual or customer. All of its insights focus on broad, aggregate patterns only. That holds for a single person and for a single customer such as your company. The statement is limited to research and aggregate usage analysis, however. Anthropic runs a different version of Clio to improve its safety systems, and those results can be linked back to individual accounts, with strict access controls restricting them to a small number of authorized staff.